Carlos has thirty minutes at his accounting team's offsite to discuss bringing AI agents into their work, and he wants prompts that lead to more than polite nodding.

Claude Academy's course "Building Effective Human-Agent Teams" suggests two reflection questions on readiness for multiplayer AI, in which agents take part in a team's work. The first asks which of the five readiness questions the team would disagree about most. Those five ask whether information is open and searchable, whether owners are written down with agents included, whether every teammate has the right tools, whether agent work can be checked before a person sees it, and whether a written north star (a clear goal) exists.

The second asks what is private by habit on the team that could be open on purpose. Carlos can give each question half of his session.